A news-briefing app has an agent research whichever topic a reader submits. One request concerns shipping rates and the next concerns chess openings, so nobody can write down the needed websites beforehand.

Environments in Claude Managed Agents, created in the TypeScript SDK with `client.beta.environments.create`, have a networking mode. In `limited` mode, the `web_search` and `web_fetch` tools reach only hosts named in `allowed_hosts`. When the sites can't be listed in advance, the other mode is `unrestricted`.

That mode gives the whole sandbox full egress, meaning outbound network access, and its effect is not confined to the web tools. Secrets and sensitive files should therefore be kept out of the sandbox. A developer or coding assistant setting this up for someone else should offer `unrestricted` with that warning and let the owner decide. The agent also needs both web tools set to `enabled: true`.